**We have twelve tools today and plan to connect a few MCP servers next quarter. At what point is tool search worth adopting?**

The rough threshold is about 10K tokens of tool schemas. The Claude API's tool search tool keeps tools marked `defer_loading: True` out of the prefix until Claude needs them, so the benefit tracks how much schema text you defer. At your current size, expect little: in the Claude Cookbook's cost optimization example of August 9, 2026, an agent with about a dozen tools went from 2,125 to 1,696 tokens, a saving of 429.

Once schemas run past roughly 10K tokens, tool search often pays for itself. MCP servers reach that size quickly, so measure again after you connect them.